**Browser Compatibility page in the Zoom plugin's cobrowse-sdk skill**

Browser Compatibility is a troubleshooting page in the cobrowse-sdk skill of the Zoom plugin for Claude, a partner-built plugin in Anthropic's knowledge-work-plugins GitHub repository for planning, building and debugging Zoom integrations. The file is `partner-built/zoom-plugin/skills/cobrowse-sdk/troubleshooting/browser-compatibility.md`. It gives two pieces of advice: validate the supported browser matrix, meaning the set of browsers an integration supports, and test the privacy and cookie constraints that may affect cobrowse sessions.